**Q: Do I lose URL fetching on any model if I go from the Claude API to Claude Platform on AWS?**

No model loses it. Claude Platform on AWS offers the web fetch tool, which lets Claude retrieve full content from webpages and PDF documents, on all models. It is available through both the Messages API and Managed Agents, which matches its availability on the Claude API.

With the Messages API, you add a `web_fetch` tool to the request's `tools`:

```json
{"type": "web_fetch_20250910", "name": "web_fetch", "max_uses": 5}
```

With Managed Agents, web fetch is on by default once the agent toolset is added, and `max_uses`, `citations` and `cache_control` are not available for it.